An engineer at a small biotech startup is drafting a note for his team about tools they might add to Claude. His colleagues work on biomolecules all day, and one of them asks a plain question: is this a single narrow helper, or a larger bundle, and how large?

He can answer with a number. The NVIDIA BioNeMo Agent Toolkit, a plugin made by NVIDIA BioNeMo and listed in the Claude plugin marketplace on claude.com, contains 40 NVIDIA BioNeMo skills. All 40 are described as being for biomolecular research. In his note he writes that the one plugin holds 40 skills from NVIDIA BioNeMo aimed at their field, which tells the team it is a collection.